# Checklist: taking a Go, Ruby, or PHP memory demo to production

The memory tool examples for Go, Ruby, and PHP keep their files in an in-memory store so that they run on their own. Claude's memory tool is client-side, so the application runs every operation Claude requests, and a demonstration store needs work before it ships.

**1. Know who runs the loop.** Go and Ruby have no memory helper, so their examples drive the tool-use loop by hand: read the `tool_use` block that ends Claude's reply, perform the operation, put the output in a `tool_result` block, and send the conversation back. PHP wraps the handler closure in its generic `BetaRunnableTool`.

**2. Swap the store.** Replace the in-memory store with storage the application controls.

**3. Add path validation.** The demonstration stores skip it. A handler must refuse every path that falls outside `/memories`, a safeguard known as path traversal protection.

**4. Cover every command.** Setup has two halves: the entry `{"type": "memory_20250818", "name": "memory"}` in the request's `tools` array, and a handler for each memory command. Branch on the `command` field inside the block's `input`, whose values include `view`, `create`, `str_replace`, and `insert`, and leave no command unhandled.

**5. Decide on return strings.** The documented behaviors and messages are recommendations. Claude reads whatever text the tool result holds, so different wording is allowed when the application needs it.

**6. Prepare for images and long files.** The tool description that Claude receives says `view` displays `.jpg`, `.jpeg`, and `.png` files and truncates text views of files longer than 16,000 characters. Calls on image paths and follow-up ranged views of long files should both be expected.